**Q: What's the difference between verifying a security finding and triaging it? And why the fuss about triage lately?**

In Anthropic's May 27, 2026 guide "Using LLMs to secure source code," verification confirms that a finding is exploitable, while triage assesses its patching priority. When discovery took more effort, the engineer who found a bug also triaged it. Now that models can quickly find large numbers of candidates, Anthropic says triage has become the bottleneck.

Proper triage helps prevent alert fatigue. Given too many duplicated or severity-inflated reports, product engineers may stop reading them, even the ones that need immediate patching. Open source maintainers are especially likely to be overwhelmed by untriaged findings, since they receive reports from many different users of their software.